**My team lives in GitHub, Slack, and Linear. I assumed the Claude desktop app's Code tab only knows about my project folder. True?**

That's not the case. Claude Code Desktop, the Code tab of the Claude desktop app, can connect to external tools, and GitHub, Slack, and Linear are all examples of what it connects to. The aim is to bring your workflow together.

Connected tools also combine with scheduled tasks, which run Claude automatically on a recurring basis. One example is a briefing that pulls from the tools you have connected. Using the Code tab requires a Pro, Max, Ultra, Team, or Enterprise subscription.